**Moving through a long Claude Code conversation faster**

Two options help when the mouse wheel feels slow in Claude Code's fullscreen rendering and you don't want to adjust the scroll speed. For half-screen jumps up or down, press the `PgUp` and `PgDn` keys. If you would rather scroll with your terminal's own scrollback than have Claude Code handle scrolling, change to the classic renderer by running `/tui default`.